A request in Claude Code sometimes needs tools from an MCP server that has not finished connecting in the background. Restarting the session is unnecessary, because Claude can wait for the server or servers. Which tool does the waiting depends on tool search: `ToolSearch` does it when tool search is on, and when tool search is off, Claude Code offers `WaitForMcpServers` for the purpose.